**On Claude Platform, my EFS bucket keeps being refused for transcripts and that blocks the whole save. Can I save just the Sealed Safety Data setting for now?**

Yes, provided the page gives you the option. On Claude Platform, open the workspace's Data retention page in the Claude Console and pick **Not copied to your storage** under **Safety Case and Transcript storage**. You can then save **Sealed Safety Data storage** by itself for your Enterprise Frontier Safeguards (EFS, in beta) bucket on Amazon S3. If **Not copied to your storage** isn't among the choices shown, contact your Anthropic account team.